The pitch-deck skill in anthropics/financial-services validates a populated PowerPoint deck visually by turning it into slide images with two commands:

```bash
soffice --headless --convert-to pdf presentation.pptx
pdftoppm -jpeg -r 150 presentation.pdf slide
```

The first command converts `presentation.pptx` to a PDF, and the second turns `presentation.pdf` into JPEG images. Claude then checks each slide image against the skill's Phase 4 validation checklist. The skill warns that LibreOffice, its validation tool, does not render PowerPoint files accurately.